A board game rules checker has run on Claude Opus 4.5 (`claude-opus-4-5-20251101`) for a long time. Its maintainer wants the model to work through tricky card interactions before ruling, and plans to copy a setting from a newer project that lets the model choose its own depth.

That setting, adaptive thinking, isn't supported on this model. Three models have thinking off by default and support manual extended thinking only:

* Claude Opus 4.5, which is deprecated on Anthropic-operated platforms
* Claude Sonnet 4.5, which is retired, except on Amazon Bedrock (`bedrock-runtime`)
* Claude Haiku 4.5 (`claude-haiku-4-5-20251001`)

Manual extended thinking is the legacy mechanism: `type` is `enabled`, and `budget_tokens` sets a target for thinking tokens. The Python SDK call keeps that budget below `max_tokens`:

```python
import anthropic

response = anthropic.Anthropic().messages.create(
    model="claude-opus-4-5-20251101",
    max_tokens=16000,
    thinking={"type": "enabled", "budget_tokens": 8000},
    messages=[{"role": "user", "content": "Can a player counter a discarded card?"}],
)
```